**Q: I'm adding a tool feature to the Anthropic Python SDK, and I figure I should reject unsupported media types and oversized inputs on the client before sending. That's what reviewers want, right?**

No. The CLAUDE.md contributor guide in `anthropics/anthropic-sdk-python` lists "Validating what the API validates" among its common mistakes, and says to let the server reject media types and lengths.

There is one exception: the client may need a cap for its own safety. In that case the guide says to make the cap configurable, and it points to `AgentToolContext.max_image_base64_bytes` as an existing example. For such a cap, `None` is the only off-switch, so no other value should be treated as disabling the limit.